**Keeping a re-opened session that has no work yet**

A session on Claude Code's self-hosted runner can be re-opened and then have nothing to run. Such a session would be released when `--startup-timeout-min` is reached. An operator who prefers it to last until `--release-idle-session-min` got a way to do so in Claude Code 2.1.359 (January 5, 2027). The runner option for this behavior is named `--ready-idle-counts-as-idle`.